An event planner types into her company's booking assistant, "Move the Friday dinner somewhere quieter, and half the guests now arrive by boat." Nobody on Kwame's development team imagined such a request, and two dinners are booked that Friday. His fixed sequence of steps has no branch for either problem.

An agent on the Claude API suits cases like this. In an agent, Claude has a set of basic tools and works out its own plan for using them. Agents can handle novel situations that weren't anticipated during development, and they can ask users for additional input when needed.

Rebuilt as an agent with tools for searching venues and reading bookings, the assistant could ask the planner which Friday dinner she means, then plan around the boat arrival. Kwame should weigh this against behavior that is less predictable than a workflow's predefined series of calls.